**Q: So the Meeting Prep Agent puts together a nice deck before each meeting. I figure that goes out to the client ahead of time as a pre-read, right?**

No, the deck is meant for the advisor. The README of the Meeting Prep Agent managed-agent template in Anthropic's anthropics/financial-services repository carries a warning under the label "Not guaranteed": "this pack is for the advisor, not the client. No client-facing send." The briefing pack is produced before every client meeting, and the template's `pack-writer` tier saves it as `./out/briefing-<client>.pptx`. The client appears in the file name, but the advisor is the intended reader, and the template includes no send to the client.